**My CLAUDE.md is huge now and Claude Code keeps skipping rules. Is this a bug?**

No, this follows from how the file works. CLAUDE.md, the instructions file that Claude Code loads at launch, is guidance and not enforced configuration. Each line in it competes with all the other lines for Claude's attention. As the file grows, it competes with itself more, and Claude follows any single rule less reliably.

The usual path into this trap is adding a rule every time you hit a problem, until the file is one giant list. Writing everything down is the wrong goal. Aim for a tight file instead, because Claude actually follows a larger share of a lean CLAUDE.md than of a long one.